To see mentions and post replies, the Slack app behind the Claude Managed Agents bridge in anthropics/claude-quickstarts must hold two Bot Token Scopes, `app_mentions:read` and `chat:write`; direct messages also call for `im:history`. With scopes added under OAuth & Permissions, Install to Workspace yields a token beginning with `xoxb-`. A separate page, Basic Information, shows the Signing Secret, which belongs in `SLACK_SIGNING_SECRET`. The `xoxb-…` token belongs in `SLACK_BOT_TOKEN`.